Claude Fable 5.2, identified as `claude-fable-5-2`, reached six platforms when it launched on November 9, 2026:

- the Claude API
- Amazon Bedrock (`bedrock-runtime`)
- Claude Platform on AWS
- Claude Models on Google Cloud (Anthropic managed)
- Claude Models on Google Cloud (Google managed)
- Claude in Microsoft Foundry

Amazon Bedrock and Claude Platform on AWS were separate entries in that list, as were the two Google Cloud offerings.